`display`, a setting of the thinking feature in the Claude API, has no value that exposes raw thinking. Thinking is the work Claude does before answering, and the text returned in a thinking block is a summary written by a different model. Trying other `display` values will not turn that summary into the original. For the rare case in which raw thinking is needed, the route is to email Anthropic sales at sales@anthropic.com.